Not every MCP server uses OAuth; some expect a bearer token, an API key, or another fixed credential. Claude can keep such a value in secure storage and attach it to each request it sends to that server, though you can't view the value again after saving. On Free, Pro, Max, Ultra, Team, and Enterprise plans, you set this up by entering the credential as a request header in the **Add custom connector** dialog.